Aiko maintains a Model Context Protocol (MCP) SDK that passes all its protocol tests, but its plans live in her head and breaking changes are announced in chat. She wants the highest official standing and asks what paperwork is missing.

Tier 1 (Fully Supported) of the MCP SDK tier system has four requirements about releases and published material. The SDK needs a stable release with clear versioning, meaning idiomatic versioning patterns and a documented breaking-change policy. It needs comprehensive documentation with examples for all features. It needs a published dependency update policy. It also needs a published roadmap: concrete steps and work items tracking implementation of the required specification components, which are the non-experimental features and optional capabilities.

Aiko's list is therefore to write down the breaking-change policy, add an example for each feature, and publish the dependency policy and the roadmap.